To apply a database migration on a temporary branch before committing it, a Claude user can turn to a connector in the Claude marketplace on claude.com. The temporary branch receives the migration first, and the commit comes after that step. This workflow belongs to the Neon connector, which manages Neon projects through Claude and lists applying migrations on a temporary branch as one of its features.